If a customer sends a revised drawing after the estimator has confirmed the design, the earlier confirmation does not carry over: the design step runs again and the job returns for a fresh check. Hours and price are also outside it, since both come at Gate 4, with the hours shown alongside their basis. Any cost-down idea arising from the part model remains internal and never goes to the customer via any gate. These exclusions define the limits of a Gate 3 yes in Chain 1 of the Claude for Manufacturing plugin.